**Why the reranking reply has no closing tag**

A reply such as `<relevant_indices>1, 4, 7` has an opening tag and no closing one. That is the expected shape when `claude-haiku-5-5` ranks documents in the Claude Cookbook guide on retrieval augmented generation (July 2, 2024). The Python parser therefore only has to remove the opening tag:

```python
indices_str = response_text.split("<relevant_indices>")[-1].strip()
```

After that, `indices_str.split(",")` yields the items and `int(idx.strip())` turns each into a document index. The missing tag is explained by one argument of the `client.messages.create` call, `stop_sequences=["</relevant_indices>"]`, which trims it from the reply.